On a locked-down Linux host, Fatima starts Claude Code, sees a notice at launch, and finds that her other sessions can't send this one anything.

The likely cause is a missing inbox socket, the endpoint where cross-session messaging (v2.1.224 or later on macOS and Linux) delivers messages. On macOS and Linux, Claude Code refuses to create the socket in a directory it can't accept, for example one that another user owns. It uses a private per-user directory, `/tmp/cc-socks-<uid>`, instead.

When Claude Code can't accept any directory, the session runs without an inbox and shows a notice. Fatima can confirm this in `/status`, where the `Peer address` row reads `unavailable` and gives the reason. For more detail, she checks the `--debug` log, which records the full refusal.